**I'm new to Zoom development and my React Native app is acting strangely. Before I dig through logs for hours, what's the very first thing I should verify?**

Start with the integration surface, meaning which Zoom SDK and flow your app is actually built on. That is check number one in the Video SDK React Native preflight runbook from the partner-built Zoom plugin for Claude (anthropics/knowledge-work-plugins). Confirm that the app is a Video SDK custom session flow for React Native and not a Meeting SDK integration. Then verify that your UI and state are driven by session events rather than meeting semantics. The runbook adds one more point: wrapper platforms require checks that the JavaScript side and the native side of the bridge stay synchronized.